Nadia hands long refactoring jobs to Claude Code's background agents while she reviews pull requests. Her team's rule is that all of this work goes through the company AI proxy, and she has the proxy's address and token exported in her shell. She assumes that covers it.

It may not. The proxy is an LLM gateway between Claude Code and the model provider, and a gateway exported only in the shell doesn't reliably reach background agents hosted by Claude Code's supervisor. Any gateway that background agents must always route through belongs in a Claude Code settings file, in its `env` block:

```json
{
  "env": {
    "ANTHROPIC_BASE_URL": "https://llm-gateway.example.com",
    "ANTHROPIC_AUTH_TOKEN": "sk-gateway-key"
  }
}
```

Nadia puts her values in `~/.claude/settings.json`, which applies to all her projects. She avoids the project's `.claude/settings.json`, because that file is committed and shared with everyone who clones the repository.